**"Point at a reference" in Claude Code prompts**

"Point at a reference" is a pattern from the Claude Code prompt library. The prompt names an existing file, test, or pattern for Claude Code to match, so the new code comes out consistent with what the project already contains. For example:

```text
add a settings page that follows the same layout as the profile page
```

The profile page is the reference in that request, and the settings page is the new work that should match it.